**Q: For Zoom webinar registration, is the registrant status update a PUT while the questions update is a PATCH? I keep second-guessing it.**

Your memory is right. In the Zoom Meetings API, as inventoried by the Zoom plugin in Anthropic's knowledge-work-plugins repository, the two updates use different methods:

```
PUT   /webinars/{webinarId}/registrants/status
GET   /webinars/{webinarId}/registrants/questions
PATCH /webinars/{webinarId}/registrants/questions
```

The PUT request updates a registrant's status and has the operation ID `webinarRegistrantStatus`. On the questions path, GET lists the webinar's registration questions (`webinarRegistrantsQuestionsGet`) and PATCH updates them (`webinarRegistrantQuestionUpdate`). Both paths sit under the webinar's `/registrants` path, and the status path has no registrant ID in it.